# Decision Guide: Plugin Skill, Project, or Custom Skill for Offers in Claude Cowork

Claude Cowork gives HR teams several building blocks for offer work. A skill has a slash name, such as `/draft-offer`, and may come from a plugin or be one you save yourself. The right choice depends on the need.

| Need | Use |
|---|---|
| An offer letter with comp details and terms | `/draft-offer` from the Human Resources plugin |
| Negotiation guidance for the hiring manager | `/draft-offer`, which is already structured to draft it |
| A check of a proposed offer against your comp bands | `/comp-analysis` from the Human Resources plugin |
| Templates and tone that stay attached across regular offers | A project created from the role's offers folder |
| A repeatable run that follows your own rules | A custom skill such as `/offer-package` |

**Start with the plugin** when you want a ready structure. The Human Resources plugin includes 9 skills that span recruiting, onboarding, performance reviews, comp analysis, and org health reporting, so it helps beyond the offer stage too. Treat `/draft-offer` as a starting point for your offer workflow.

**Add a project** once offers become a regular job for you. Making it from the role's offers folder keeps your templates and tone in place.

**Make your own skill** after a task has turned out the way you want. Give Claude your rules, for example your email tone and branded deck layout, and send a prompt like "Make what we've done in this task so far into a skill called /offer-package." Read through the skill afterward, and save it yourself if Claude has not done so.